**Q: Got a stream object back. Now how do I show the words live?**

*My script calls `client.messages.stream` in the Anthropic Ruby SDK and then just sits there with a variable. I'd like Claude's answer to appear in the terminal bit by bit.*

Iterate over `stream.text`, a helper on that object which yields the response's text as it arrives from the Claude API:

```ruby
stream = client.messages.stream(
  model: :"claude-opus-5-6",
  max_tokens: 64000,
  messages: [{ role: "user", content: "Describe a lighthouse" }]
)

stream.text.each { |text| print(text) }
```

One condition applies: the loop works only on a stream that hasn't been consumed yet. Calling `stream.accumulated_message`, which waits for the full message, consumes it, and `stream.text` yields nothing afterward. Print first, then ask for the complete message.